**Our laptops and servers can't reach downloads.claude.ai. Can people still use SSH remote sessions in Claude Desktop on 3P?**

Yes, as long as the remote machine runs Linux and Claude Desktop on third-party (3P) was installed with the offline installer. In that setup, neither the user's device nor the remote host needs a connection to `downloads.claude.ai` for Claude Desktop to set up a Linux host for an SSH remote session. The offline package carries the two programs that the host needs, the remote server and the Claude Code engine. This doesn't extend to macOS or Windows hosts, because the offline installer doesn't include those programs for them. Point your users at Linux hosts only while that domain is blocked.